The Figma MCP server, listed in the Claude marketplace as the Figma connector, can generate code from selected frames or nodes. A user points to the design in one of two ways: by selecting a frame in Figma, or by providing a node URL. An AI agent then turns that design into code. The listing places this first among the connector's key features.